The maker of a crossword-construction tool has two goals for every puzzle: a valid grid and lively clues. She plans to launch each agent job with a theme message and two separate definitions of success.

Claude Managed Agents (beta) won't accept that opening. When a session (an agent instance within an environment) is created, the `initial_events` list can seed it with exactly two event types: `user.message` and `user.define_outcome`. The list holds a maximum of 50 events, and no more than one of them may be a `user.define_outcome`. A second one makes the create request fail with a 400 status, and no session is created.

Her fix is to send a single `user.define_outcome` whose required `rubric` covers both the grid and the clues. The theme and any word lists go in `user.message` events, with the total kept at 50 or fewer.